**`usage.iterations`: the per-attempt ledger**

`iterations`, nested inside `usage`, logs every attempt made under server-side fallback, the beta Claude API feature that hands a refused request to another model and returns a single response. An attempt is one model's run at the request. Because each attempt gets its own record, this array is where consumption for the whole request can be read. The counts at the top level of `usage` are narrower: they belong to the attempt that produced the returned message, and they never combine tokens from different models.